`baseURL` tells a `ClaudeLanguageModel` where your relay server lives when Claude for Foundation Models (Swift, beta, OS 27 betas) runs in `.proxied` mode. Standard Messages API requests arrive at that address. The relay adds `Authorization: Bearer <credential>`, using a Workload Identity Federation access token or a Developer API key, and forwards the request to `https://api.anthropic.com`. The `headers` dictionary travels with every request so that the relay can authorize the caller. An empty dictionary sends none:

```swift
ClaudeLanguageModel(
  name: .sonnet5,
  auth: .proxied(headers: [:]),
  baseURL: URL(string: "https://api.example.com/claude")!
)
```